**Half the answer vanished after enabling citations**

*My UI showed full replies before. I switched on Claude citations and now it displays only the opening words. The code grabs the first block of the reply.*

Reading a single block is the likely cause. With the Claude API's citations feature enabled, a response might be made up of multiple text blocks. Each block can contain a claim along with a list of citations supporting it, and each citation points to a specific location in one of your source documents. Loop over all the text blocks in order and display every block's text. Handle a block's citations as a list, since one claim may have several. The location format depends on the cited document: pages for PDFs, characters for plain text, block indices for custom content.